**Prerequisites for async tool calls on Claude? Want to check before I refactor.**

Two things are always required. The model you call has to be one that supports async tools, the Claude API feature that lets your application answer a slow custom tool call right away and deliver its output later. You also need a tool loop that you wrote yourself, since your code is what sends the running result, answers Claude's wait calls and delivers the late result.

There is a third requirement if you send requests through the SDK or the CLI: use the latest version. An install pinned months ago should be upgraded before you start the refactor.